Live artifacts are the artifacts that people made in Claude Cowork before August 19, 2026. They remain listed in the **Artifacts** view and continue to work. A person can open a live artifact and share it just as before. The one thing a live artifact does not allow is editing in place, so its content cannot be changed directly where it sits.